**Q: Saw `schema_enforcement_failed` in our logs today. Never seen it. What is it?**

It's a stop reason that Claude Opus 5.6 can return when a response doesn't match your schema. Such mismatches are rare. It applies to both structured outputs and strict tool use, and Claude Opus 5.5 doesn't return it, so code written for that model may have no branch for it.

Read the stop reason first, and handle the failure before you parse the JSON or run a strict tool call:

```text
stop_reason: "schema_enforcement_failed"
```

Amazon Bedrock reports the situation differently: it returns an error instead of this stop reason. If you run Claude Opus 5.6 there, your error handling is what needs to cover the mismatch.